**Is there a weather plugin for Claude? What does it actually do?**

Yes. AccuWeather® appears in the Claude marketplace as a plugin, under the description "Hyper-local forecasts & alerts," and it can be added to Claude from its listing page. According to that listing, AccuWeather® provides hyper-local weather forecasts along with real-time alerts and detailed updates. In practical terms, the plugin's stated purpose is twofold: to forecast the weather at a hyper-local level, and to surface alerts in real time. Anyone looking for it should search the Claude marketplace's plugins for the name AccuWeather® and use the "Add to Claude" option shown there.